**Keeping ownership current after a Claude rollout**

*The person who built our team's Claude plugin just moved to another group. Is there a habit we should have for this?*

Yes: deliberate reassignment. Every quarter, and each time a champion (a power user who drives Claude adoption for a team) changes teams, ask who now owns each plugin and each scheduled task, then move that ownership on purpose. Plugins are packages of skills and connectors; scheduled tasks are saved prompts Claude runs on a schedule.

Reconsider Claude's share of the work too. Where the output has earned it, widen what Claude runs on its own. Where it hasn't, hand the task back to a person. The split drawn during the pilot is a starting point that gets redrawn as evidence arrives.